Measuring the size of a prompt in tokens is possible for Claude on Amazon Bedrock's `bedrock-runtime` endpoint, though not for every model: only select models support token counting there. The call goes to an API that belongs to Bedrock itself, and the client for it is an AWS SDK. A developer who wants a token count on this endpoint should look for Amazon Bedrock's `CountTokens` API.